Taking a pod that isn't ready out of its service is the job of a `readinessProbe`, whereas restarting an unhealthy pod is the job of a `livenessProbe`. In the sample below, both use `httpGet` on port 8080, and readiness has the shorter initial delay and period.

```yaml
readinessProbe:
  httpGet:
    path: /ready
    port: 8080
  initialDelaySeconds: 5
  periodSeconds: 5

livenessProbe:
  httpGet:
    path: /health
    port: 8080
  initialDelaySeconds: 30
  periodSeconds: 10
```

These values appear in Kubernetes Operations, an example skill from plugin-dev's enterprise-devops sample plugin in anthropics/claude-plugins-official.